**Does it matter how I hand the `auth` object to `ant beta:vaults:credentials create`? I normally feed request bodies in from a file.**

For a `wag` credential it does matter. Some releases of the `ant` CLI silently drop `scope` when `auth` arrives through standard input, so the OAuth scopes you listed get lost without a warning. Pass the object with the `--auth` flag:

```bash
ant beta:vaults:credentials create \
  --vault-id vlt_011CZkZDLs7fYzm1hXNPeRjv \
  --display-name Tickets \
  --auth '{type: wag, mcp_server_url: "https://mcp.example.com/mcp", scope: "tickets:read"}'
```

Replace the vault ID, URL and scope with yours. Because `wag` fields are immutable, a credential created without its scope has to be replaced. These credentials configure workload authorization grants, the request-only Claude Managed Agents beta that lets an agent call an MCP server as itself.